A developer building a travel-planning assistant on the Claude API wants to unlock a hotel-booking tool only after the user has picked dates. Her first version rebuilt the `tools` array on each turn, and the model's earlier thinking blocks stopped verifying. Preserved thinking replays those blocks, and a prefix check confirms that the conversation before each block is unchanged.

The fit is tool changes by value, a beta enabled with the header `inline-tools-2026-09-15`. She keeps `tools` exactly as the first request sent it, on every request of the conversation. When the booking tool is needed, she appends one `role: "system"` message that carries the change, and she handles every later tool change the same way. Appending leaves everything already sent in its place, so the earlier thinking keeps verifying while the assistant gains the new tool.